When members use Cowork's features inside claude.ai chat, an arrangement named Chat and Cowork unified, their connector use has a dedicated field in the Claude API's beta Get Connector Usage endpoint (`GET /v1/organizations/analytics/connectors`; Claude Enterprise plan, `read:analytics` scope). Use in chat conversations goes under `chat` and use in Cowork sessions under `sessions`, both nested in `chat_cowork_unified_metrics`. Code reading the response should allow for the field being absent where Chat and Cowork unified is unavailable, and for null counts in date-range requests when a value cannot be computed.